A greenhouse-monitoring company automates its AWS changes, and the engineer writing the final stage of a no-retention rollout on Amazon Bedrock needs values to test before and after switching the account on.

The AWS CLI reports a status for the account in `anthropic-zdr-platform`, the trusted access program for zero data retention (ZDR) for end customers. First, check that the status is `eligible`:

```bash
aws bedrock get-trusted-access-program \
  --program-identifier anthropic-zdr-platform \
  --region us-east-1
```

Then opt in. The account is opted in when the status is `enabled`:

```bash
aws bedrock put-trusted-access-program-account-enrollment \
  --program-identifier anthropic-zdr-platform \
  --opt-in enabled \
  --region us-east-1
```

The `eligible` check isn't the only gate. After opt-in, ZDR covers everything the account sends to the program's models, so run the second command only after all traffic that isn't eligible for ZDR has left the account.